A fund administrator asks Claude Code to look at the first quarter of 2025 for repetitive entries worth merging. Then she worries that whatever gets created will only ever cover those three months.

In the `tres-rollup-rules` skill of the TRES Finance plugin, the period she named is the analysis window. It only narrows the discovery queries so that Claude looks at recent, representative activity, and it is not the date range of the resulting rollup rule. "Q1 2025" becomes a start of `2025-01-01T00:00:00Z` and an end of `2025-03-31T23:59:59Z`, while "last 3 months" is computed from today.

The window is optional. If she had given no period, the skill would analyze all history, which it describes as fine and common.